Getting a fresh signing secret for an organization webhook endpoint has a dedicated route: POST /v1/organizations/webhooks/{webhook_endpoint_id}/regenerate_signing_secret. The webhook endpoint's ID selects which endpoint is affected, and the response is typed `BetaOrganizationWebhookEndpointSigningSecret`. Anthropic's TypeScript SDK keeps this operation in beta on the organization `webhooks` resource, spelled in camel case as `client.beta.organization.webhooks.regenerateSigningSecret`.

```ts
client.beta.organization.webhooks.regenerateSigningSecret(webhookEndpointID, { ...params })
// -> BetaOrganizationWebhookEndpointSigningSecret
```